# Timeline: The Firm-Associate Path of the litigation-legal Setup Interview

In Anthropic's litigation-legal plugin, the `/cold-start-interview` skill runs its firm-associate path for two roles, `firm-associate` and `solo`. Solo practitioners arrive after Section S3 (office management), because their brief writing, chronology building and deposition prep resemble an associate's. The path has four parts.

**Part A, the matter (2 min).** Claude collects the matter name, client, case number, court, side, stage (pleadings, discovery, summary judgment, trial prep) and upcoming key dates. It also asks for the partner and senior associate, unless the practice is solo or small without hierarchy.

**Part B, the theory (3–4 min).** The prompt reads, "Not the complaint — the story," and asks for the two sentences that would tell a jury why the client wins. Claude records each side's theory in a paragraph, the pivot fact (the fact the case turns on), key facts for and against, and the most important legal issue.

**Part C, seed documents (3–4 min).** Two exemplars are requested: the case theory memo, if there is one, and a prior house-style brief from any case. The brief yields citation format (Bluebook, ALWD, local rules), section structure, heading conventions, tone (aggressive or measured) and length norms for `/brief-section-drafter`, which then follows the firm's style instead of a generic template.

**Part D, document review setup (1–2 min).** Claude first asks for an existing privilege-log format, chronology format or review-protocol document. Without one, it asks about the eDiscovery platform (Everlaw, Relativity, DISCO, Aurora), review protocol, privilege log format, and key custodians and date range.